**The `backend-conventions` skill in terraform-provider-anthropic**

`backend-conventions` is a sample skill in the GitHub repository anthropics/terraform-provider-anthropic. It is defined in a `SKILL.md` file at `examples/managed-agents/coding-agent/backend-conventions/SKILL.md`, inside the `coding-agent` example for Claude Managed Agents. The file opens with YAML frontmatter, the block between two `---` lines, which has two fields, a name and a description:

```yaml
---
name: backend-conventions
description: House rules for the backend monorepo — apply them to every change and review.
---
```

The description presents the skill as a set of house rules for a backend monorepo and says that they apply to every change and every review.